Before wiring up live data, a developer at a pet insurance comparison site wants a realistic test fixture for the parser that reads security sign-off events from Claude's Compliance API Activity Feed. This `org_security_control_attestation_updated` activity shows a person's first attestation (recorded value) for a control on the Security posture page:

```json
{
  "id": "activity_01Hq7ZtYc4Vb2NmKx8RsPd3W",
  "type": "org_security_control_attestation_updated",
  "created_at": "2026-10-20T15:04:00.220114Z",
  "organization_id": "org_01JuY4bkwkH1x4PodBJaWmh2",
  "organization_uuid": "91012d09-e48b-438e-a489-1bebfd8fa6f9",
  "actor": {
    "type": "user_actor",
    "email_address": "priya@example.com",
    "user_id": "user_01WxYzAbCdEfGhJkMnPqRsTu",
    "ip_address": "192.0.2.34",
    "user_agent": "Mozilla/5.0..."
  },
  "control": "directory_sync_enabled",
  "action": "attested",
  "status": "accepted_risk"
}
```

The `user_actor` shows that a person made the change and carries that person's email address, user ID, IP address and user agent. `attested` means the control had no attestation, and `accepted_risk` is the value Accepted risk. The fixture also exercises optional fields: `previous_status` is absent on `attested` activities, and `review_date` is absent when no end date was saved.